**Decision guide: does the Elixir LS plugin fit your project?**

The Claude marketplace carries a plugin called Elixir LS (elixir-ls-lsp). It brings the ElixirLS language server, a background program that analyzes Elixir code, into Claude Code and supplies code intelligence and diagnostics for Elixir projects. Four questions help settle whether it suits your work.

**Which files do you work in?** The plugin covers three kinds of file. Elixir source files end in `.ex`, Elixir scripts end in `.exs`, and Phoenix HEEx templates end in `.heex`. A project containing any of these has files that the plugin supports, and a Phoenix project's HEEx templates are included along with its Elixir code.

**Is your machine ready?** Elixir and Erlang both have to be installed. If either one is missing, install it first, since both are prerequisites.

**How do you prefer to install tools?** ElixirLS itself can be obtained in three ways. Homebrew users can run `brew install elixir-ls`. Nix is the second option. Developers who use neither can build ElixirLS from source.

**Do you already know ElixirLS from an editor?** Popular editors, VS Code and Neovim among them, use this same language server. If you have worked with ElixirLS in either one, the plugin gives Claude Code access to the server you already know. Using one of those editors is not among the listed prerequisites, which are Elixir and Erlang.